**Q: Now that Claude Science has moved out of its own app and into Claude, do I have to buy it as an add-on? I'm on Max, and my lab has a Team plan.**

There is nothing separate to buy, because Claude Science is still included in your plan and the move changes neither pricing nor billing.

* **Pro, Max, and Ultra:** usage counts toward the same limits as the rest of Claude, and usage credits work as they did before.
* **Team:** usage counts toward the same limits as the rest of Claude, and the organization's extra usage settings still apply.
* **Enterprise:** usage is billed as before, under the organization's existing usage and spend settings.

On your Max account, a Claude Science chat counts toward the same limits as your other Claude use.